The result of `anthropic.DefaultClientOptions()` should not be passed to `anthropic.NewClient` in the Anthropic Go SDK v2 (Claude API version `2026-10-21`). `NewClient` applies those defaults on its own. When they are passed in as well, the credential they find in the environment counts as one you passed. Two passed credentials are an error in v2, and every request from such a client fails.

```go
// Defaults are already applied
client := anthropic.NewClient(option.WithAPIKey(apiKey))
```